Writing `mcp.example.com` rather than `mcp.example.com:443` as an allowed host opens all of that host's ports to a self-hosted Claude Managed Agents server, so `mcp.allowed_hostnames` should spell out the ports actually used. The opposite format applies to a second list checked during beta workload authorization grant setup. When a newly added host is private and its DNS records are under your control, add its name alone, without a port, to `mcp.private_hostnames` too.